**`managed_auth_distinct_user_count` and `individual_auth_distinct_user_count`**

`managed_auth_distinct_user_count` counts the distinct users whose use of a connector ran on Enterprise Managed Auth, meaning an organization-managed credential provisioned through the organization's identity provider. The value is read from the token record that each request used. Its companion, `individual_auth_distinct_user_count`, counts distinct users who ran on their own individual credential, connected through their own consent flow, and it obeys the same measurement, attribution and null rules. Both appear in Get Connector Usage (`GET /v1/organizations/analytics/connectors`), a Claude API endpoint for Claude Enterprise plans that requires the `read:analytics` scope.